**Declaring which language is spoken in a Zoom meeting**

English has the language ID 0 when a Windows app built on the Zoom Meeting SDK states what language a meeting is held in. Other choices can be looked up with `GetAvailableSpokenLanguageList()`, which the Zoom plugin's captions example (anthropics/knowledge-work-plugins) recommends for getting all options. The chosen integer is handed to the caption controller, and the result comes back as an `SDKError`. The method that accepts the ID is `IClosedCaptionController::SetMeetingSpokenLanguage(int)`.

```cpp
err = g_captionController->SetMeetingSpokenLanguage(0);  // 0 = English
if (err != SDKERR_SUCCESS) {
    std::cerr << "Failed to set spoken language: " << err << std::endl;
}
```